**Why raw Zoom data can arrive late or go missing**

Delayed or lost data in a Zoom Windows Meeting SDK application may come from doing too much work at the moment a frame is delivered. A call like `SaveToNetwork(data)` is too slow for that spot, and `EncodeH264(data)` blocks it. The spot in question is the frame callback, `onRawDataFrameReceived`. In Anthropic's knowledge-work-plugins repository, the Zoom plugin's raw video capture guide attributes the underlying rule to official documentation, which warns against heavy operations inside raw data callbacks.